**Enabled Claude Science in my browser. Desktop app doesn't show the plugin. Fix?**

Reload first. In the Claude desktop app, select **View > Reload**, a step you should take whenever you've turned on Claude Science (beta) in a browser. On claude.ai, reload the page.

If the Claude Science plugin is still missing and you're on a Pro, Max, or Ultra plan, open claude.ai/science. In the Claude desktop app you can instead go to **Settings > Capabilities > Claude Science**.

Also confirm that you're signed in to the account you meant to use. Claude Science needs a paid Claude plan, and on a Team or Enterprise plan you should ask an Owner whether it's on for your organization.